**Is there a `blocked` or `paused` status in Claude Managed Agents? I need to detect when the agent is stuck on a tool approval.**

There isn't a separate one. Several situations share the `idle` status:

- waiting for a `user.message` to continue working
- blocked until you send a `user.tool_confirmation`
- blocked until you send a `user.custom_tool_result`
- paused because the session's budget cap was reached

To learn more about why the agent stopped, read the `stop_reason` attached to the status. A session waiting on your client carries `stop_reason: requires_action`, while one paused at its budget shows `budget_reached`. Branch on that value instead of on `idle` alone.